Claude Fable 5.2 might make its first tool call before saying anything about what it is about to do. The fix is to ask in the prompt for an opening line, a brief statement to the user ahead of that first call. The same model sometimes writes few progress updates during long runs of tool calls, so a request for regular updates belongs alongside it. Its prompting guide covers this under keeping users informed during long turns.